Renaming isn't required to keep both versions available when an uploaded custom skill and a skill committed to GitHub happen to be called the same thing. In the Claude Managed Agents beta, the agent is given the pair, and each one comes with a path of its own. The outcome is identical when the matching names come from two different mounted repositories. A shared name between a repository skill and an entry in the agent's `skills` array therefore leaves neither one hidden.